**Does the machine hosting Claude apps gateway report to Anthropic?**

From Claude Code v2.1.227 on, no telemetry goes to Anthropic from the process that hosts Claude apps gateway. Earlier releases sent startup telemetry plus a single boot-time `HEAD` request. The process in question is the Claude Code CLI, and it follows the third-party rules used for Amazon Bedrock and Google Cloud's Agent Platform deployments. The command that runs under those rules is `claude gateway`.